Two cofounders are sketching a fitness coaching app with live video. One keeps saying they need Zoom's meeting kit, the other says the video kit, and neither is sure the two differ. They also want an AI assistant to work with Zoom and are mixing up the ways it could connect.

These are the confusions that the `start` skill of the Zoom plugin for Claude aims to prevent. The skill, part of the partner-built plugin in anthropics/knowledge-work-plugins, states that it "Prevents common early mistakes, especially Meeting SDK vs Video SDK and REST API vs MCP confusion." The first pair is Zoom's Meeting SDK and Video SDK; the second is Zoom's REST API and MCP, which the plugin connects to through bundled Zoom MCP servers. The cofounders can run `/start` with their idea before choosing either option from each pair.